Before changing the sign-in settings of a travel agency's Claude connector, release manager Samir drafts two precautions. One is an email asking each user to wait until their own saved settings expire. The other is a freeze on staging tests, in case they leak into production.

Neither precaution is necessary, given how Claude caches OAuth discovery documents (an MCP server's protected resource metadata and the authorization-server metadata that it points to). The cache holds one entry per server URL. All Claude users who connect to the same server URL share that single entry, so there is no per-user expiry to wait for. Distinct URLs, such as staging and production, cache independently.

Samir can change staging freely as long as it has its own URL. For production, he allows for the staleness window of about five minutes by default, after which one successful refresh propagates the new value to everyone.